Model switches made from the Claude mobile app or from claude.ai changed in Claude Code 2.1.332. If the user has no effort level saved for the model being switched to, the effort level saved for the previous model is kept. The carry-over is described only for the case where the new model has no saved level.